**`context_management`: thinking block clearing requires thinking**

`context_management` is the Claude API request field through which thinking block clearing is configured. The clearing feature has one precondition tied to the `thinking` field: thinking has to be on. When a request asks for thinking block clearing while thinking is off, the API returns a 400 error. Thinking can be off because the request sent `{"type": "disabled"}`, or because the field was left out on a model such as Claude Opus 4.8, where thinking is off by default.